**Two of our repos call Claude Sonnet 5 on Bedrock, and one has `global.` at the front of the ID. Did somebody make a typo?**

Probably not, because Claude Sonnet 5 has two valid Bedrock identifiers, each tied to its own platform entry:

| Platform | Model ID |
| :---- | :---- |
| Amazon Bedrock | `anthropic.claude-sonnet-5` |
| Amazon Bedrock (bedrock-runtime) | `global.anthropic.claude-sonnet-5` |

The bedrock-runtime form is the plain Bedrock ID with `global.` added in front. Check which of the two each repo talks to: the one using bedrock-runtime should carry the prefix, and the one using Amazon Bedrock should start with `anthropic.`. Both differ from the Claude API ID, which is the bare `claude-sonnet-5`.